On the Claude API's List Invites endpoint (`GET /v1/organizations/invites`, beta organization API), the `roles[]` filter selects invites by role. For Console and API organizations it accepts five values: `user`, `developer`, `billing`, `admin` and `claude_code_user`. This list is specific to those organization types, as Claude Enterprise organizations have their own accepted values. The parameter can be repeated, with the values OR'ed together.